**Bidirectional data flow in MCP Apps**

MCP Apps, interactive interfaces that a Model Context Protocol (MCP) host renders in the chat, exchange data in both directions. The app can call any tool on the MCP server, and the host can push fresh results to the app. Both directions rely on existing MCP patterns. A standalone web app has no such foundation to draw on: to do the same job it would need its own API, its own authentication and its own state management.